**Isn't Claude Platform on AWS just Bedrock under another name? I expected identical Claude Code features.**

They're different providers. On Claude Platform on AWS, you buy Claude through AWS Marketplace but call the Anthropic API, and you set `CLAUDE_CODE_USE_ANTHROPIC_AWS`. It has two Claude Code features that Amazon Bedrock doesn't: web search, and the Advisor in Claude Code v2.1.300 or later. The Advisor is deprecated and turns off starting in January 2027.

GitHub Actions runs the other way: Bedrock supports it and Claude Platform on AWS doesn't. Also missing on Claude Platform on AWS are fast mode, Channels, the analytics dashboard, server-managed settings, `/design-sync`, `/import`, and the features that require a Claude subscription, apart from partial Desktop support via Claude Desktop on 3P.